**Most of my tasks pass at lower effort on Claude, but a handful only pass at the higher setting. Am I stuck paying for high effort on everything?**

You aren't. That result is a mixed effort curve, and the tasks that flipped between settings are the candidates for two further Claude API cost levers.

One is re-running failures at higher effort: run everything at a low setting and retry only what fails, which needs a usable failure signal such as tests, a checker or a validator. The other is varying effort per user turn, so routine turns run low and only hard ones run higher. It uses per-message effort, which keeps the cached prefix, so check where that form is accepted. Validate either lever on your eval.